A network engineer at a shipping terminal blocks outbound traffic by default and opens hosts only on request. The desktop team asks him to allow "whatever Box needs" for Claude Desktop, and he wants exact hostnames before touching the firewall.

The Box connector in Claude Desktop on third-party inference has each device talk to Box directly, so the rules apply to the users' devices. They need outbound HTTPS access to three hosts:

- `mcp.box.com`
- `account.box.com`
- `api.box.com`

The first hosts Box's remote MCP server, and the last is the authorization server named in the connector entry. Allowing only the server address from the entry's URL field covers one host out of three, so his change request should list them all.